Aisha is setting up a step in her company's workflow automation tool that fetches employees' spending caps every Monday. The tool has asked her for a URL and a list of headers, and she is unsure what to enter under headers.

The step should call List Effective Spend Limits in the Claude API, `GET /v1/organizations/spend_limits/effective`, which works for Claude Enterprise organizations only and not for Claude Console organizations. The example request for this endpoint sends two headers:

```bash
curl https://api.anthropic.com/v1/organizations/spend_limits/effective \
    -H 'anthropic-version: 2026-10-21' \
    -H "Authorization: Bearer $ANTHROPIC_API_KEY"
```

The `Authorization` header authenticates the call, and its value is the word `Bearer` followed by the API key, which the example reads from the `ANTHROPIC_API_KEY` environment variable. The `anthropic-version` header, an optional string on this endpoint, is set to `2026-10-21`. Aisha copies both names and values into the tool's header fields.